**`NotFound` and `Forbidden` in MCP Events**

`NotFound` (`-32023`) in the MCP Events extension proposal (SEP-3415, created 2026-10-05) reports that a referenced entity does not exist: either the event name is unknown, or no subscription matches the key given to `events/unsubscribe`. The method implies which case applies, and `data.kind` (`"event"` or `"subscription"`) MAY disambiguate. `Forbidden` (`-32024`) reports that the authenticated principal is not permitted for this combination of event and arguments, or that its access was revoked.